The singleton hierarchy guide in the partner-built Zoom plugin, kept in Anthropic's knowledge-work-plugins repository, counts the Zoom Meeting SDK's controllers by platform. A controller is a Level 2 object that groups the features of one domain, such as audio or chat. The guide finds 15 cross-platform controllers, available on Windows, macOS and Linux, and 20 Windows-only controllers, which fall under `#if defined(WIN32)` and are not available on other platforms. Together they make a total of 35.